**Our Sign in with Claude app got published with a redirect URI on a vendor's domain that we never verified. So I can add another vendor URL the same way now that we're live?**

No, the rule tightens after launch. At publishing, only the homepage's domain needs proof, so a redirect URI (the address the browser returns to after sign-in) can sit on an unproven domain such as an authentication vendor's. Once the app is live, each new redirect URI must be on a proven domain, and the homepage must be too. Local addresses on `localhost`, `127.0.0.1`, or `[::1]` are the exception.

For that reason, register every redirect URI that you need before publishing. Sign in with Claude is in beta, so this behavior can change.